**How to find Electron Meeting SDK docs in the partner-built Zoom plugin**

These steps are for a developer who is using the Zoom plugin from Anthropic's knowledge-work-plugins GitHub repository, a Claude plugin that helps plan, build, and debug Zoom integrations, and who needs documentation for Zoom's Meeting SDK on Electron.

1. **Open the index.** Go to the plugin's Meeting SDK skill and open `skills/meeting-sdk/electron/references/electron-reference.md`, the file headed "Electron API Reference."

2. **Decide which kind of module doc fits the question.** The file says its reference set holds module docs for five areas, and a question can be matched against them:

| Topic of the question | Area listed in the Electron API Reference |
|---|---|
| Authentication or starting up the SDK | auth and SDK bootstrap |
| The meeting service or a meeting feature | meeting service and feature controllers |
| Settings | settings controllers |
| Raw data or an advanced module | raw data and advanced modules |
| The JS wrapper | generated JS wrapper documentation |

3. **Move to the Module Map.** The Electron API Reference ends with this pointer:

```markdown
Use [Module Map](module-map.md) to navigate quickly by feature area.
```

Following the `module-map.md` link is the route that the file recommends for getting around the Electron Meeting SDK documentation by feature area.

4. **Note the crawled pages behind the index.** The file lists three primary crawled references. One of them, `raw-docs/developers.zoom.us/docs/meeting-sdk/electron/download-and-install.md`, is the download-and-install page for Electron.

As an example, a developer with a question about settings would match it to the settings controllers area in step 2 and then open the Module Map to navigate from there.